One end customer's inference requests on Claude Platform can be refused by Anthropic, in part or entirely, while every other end customer of yours keeps being served as before. This can happen when Anthropic has restricted or banned the user profile whose ID those requests carry, and it can continue while that measure stays open. A restriction or ban of this kind on a user profile is called an enforcement action, or "action" for short.